A tripped circuit breaker in Inference hooks for Claude Enterprise means that Anthropic no longer contacts the organization's AI security server, the HTTPS service that normally allows or denies governed requests. The trigger is sustained failures attributable to that server. While the breaker is tripped, the failure handling setting decides every request, so all are blocked or all proceed without inspection. An automatic reset can occur when the server returns verdicts again.